# Recipe: allow only agents you created, in Python

By default, an agent in Claude Managed Agents (beta) on the `multiagent_20261001` type may invent helpers. `subagents.inline_agents` lets it delegate to agents it defines itself alongside its roster, and `workflows.inline_agents` lets a workflow (a program that runs many agents in phases) define its own. Both start as `{"type": "enabled"}`. To keep all work with agents you built and tuned, disable both and fill both lists.

```python
multiagent = {
    "type": "multiagent_20261001",
    "subagents": {
        "type": "enabled",
        "predefined_agents": roster_entries,
        "inline_agents": {"type": "disabled"},
    },
    "workflows": {
        "type": "enabled",
        "predefined_agents": run_entries,
        "inline_agents": {"type": "disabled"},
    },
}
```

Here `roster_entries` and `run_entries` are your lists of existing agents. Pass the dictionary as `multiagent=` to `client.beta.agents.create()`.

**Fill each list separately.** `roster_entries` is the roster for direct delegation, and `run_entries` is what a workflow run may use. A run never looks at the roster, so an agent wanted in both roles is listed twice. Because the two lists accept the same entry forms, one Python list can be passed to both.

**Stay between 1 and 20.** Twenty entries is the ceiling for either list. Once `inline_agents` is disabled under a member, that member's `predefined_agents` needs at least one agent, and otherwise the API answers with a 400.

**Lock one side if that is enough.** The settings are independent, so you can fix the roster and still let workflows define agents.

Amazon Bedrock supports only the `coordinator` type, so this block cannot be used there.